A game studio lets Claude Enterprise query its bug tracker through an MCP tunnel on Docker Compose, using a server certificate the studio supplied. After correcting the domain in `.env`, the developer suspects the certificate still carries the old name.

With your own server certificate, the first step in deploying a corrected MCP tunnel domain or ID is checking the certificate against the correct domain. On Docker Compose, he also prints each host's certificate names from the deployment directory and compares them with that domain:

```bash
sudo openssl x509 -in data/tls.crt -noout -ext subjectAltName
```

If any check fails, he renews the server certificate for the correct domain before applying the change.

Research preview tunnels (a **Beta** badge or **Beta token**, or no **Connect tokens** section in claude.ai) need release 3.0.0 or later for these steps.